**Which retired-model failures show up as HTTP errors?**

*Writing error handling for Claude Managed Agents. When a model we depend on gets retired, what status code should I expect, and from which calls?*

Expect a 400 in most cases. In Claude Managed Agents (beta), these requests return it:

1. Creating a session with an agent version whose model, or whose advisor model (the second model it consults), is retired.
2. Creating a session with an agent that lists another agent running on a retired model.
3. Setting a retired model on an agent or in a session override.

Two failures look different. In an existing session whose agent's model is retired, each new turn fails with a `session.error` event of type `model_request_failed_error`. A scheduled deployment fails its next run and then stops starting sessions.